# Decision guide: a 400 from the road trip planner's model picker

The road trip planner quickstart in `anthropics/claude-quickstarts` has a model picker built on `agent_with_overrides`, the Claude Managed Agents selector that overrides fields of an agent when a session is created. Picking a model can return a 400 for three separate reasons, and the error text tells them apart.

**Does the error say "Agent must be a non-empty Agent ID or agent_reference"?** The older wording is "Extra inputs are not permitted". Either one means that your org's gate for `agent_with_overrides` is not open yet. A closed gate rejects the selector as an unknown agent shape. The quickstart's advice is to use the default model until the org is enrolled in the update.

**Does it say `model must be one of: ...`?** The request named a model that is missing from `src/lib/models.ts`. Add the model to the list in that file. One edit covers both sides, because the picker and the server check share the list.

**Does it say `agent_field_not_overridable`?** Here the gate is open, but the selector carried a key that cannot be overridden. Only five keys are allowed:

- `model`
- `system`
- `tools`
- `mcp_servers`
- `skills`

In this app the error occurs only if someone edited the `sessions.create` call in `src/app/api/session/route.ts`. Open that file and remove the extra key.

To summarize the three branches: the first waits on org enrollment, the second is fixed in `src/lib/models.ts`, and the third is fixed in `src/app/api/session/route.ts`.